Mariela runs a small bakery and builds its website herself in the evenings. She wants a typeface with more character than the browser default, but she has no budget for paid lettering and does not want to guess whether she is allowed to use a font that she finds online. She also needs the styling code that makes a font appear on her pages.

OnlyFonts, a plugin listed in the Claude marketplace, addresses each of these points. Its listing describes it as "Free, openly licensed fonts and the CSS to use them." The fonts cost nothing, they carry open licenses, and the plugin also offers the CSS, the stylesheet code that applies a font to a web page.

Mariela can find the listing at claude.com/marketplace/plugins/onlyfonts. It names the maker as "system operator" and marks OnlyFonts as Anthropic verified.